The tres-asset-balance-validation skill in the TRES Finance plugin for Claude Code calls the DeBank API with `curl`. The key from the plugin's user config goes in an `AccessKey` header, and the wallet address is passed as the `id` parameter:

```bash
curl -s -G \
  -H "AccessKey: ${user_config.DEBANK_API_KEY}" \
  --data-urlencode "id=$WALLET_ADDR" \
  "https://pro-openapi.debank.com/v1/user/all_token_list"
```

The skill combines `--data-urlencode` with `-G` so that the wallet address is never shell-interpolated into the URL string.